**Zero data retention and the Claude Science desktop app**

Zero data retention isn't available for the Claude Science desktop app. An organization that has a zero-data-retention arrangement for Claude Code shouldn't assume it carries over, because that arrangement covers Claude Code sessions and not Claude Science. The standalone Claude Science app closed on December 16, 2026 (January 8, 2027 for Enterprise), and Claude Science is now in Claude.